Website Redesign & Landing Page Design, a plugin in the Claude marketplace, includes two components. The first is Pagespool for Website Screenshots, which connects to api.pagespool.com. The second is website-redesign, which covers the website redesign and landing page design itself. Both appear under the "What's included" heading of the plugin's listing on claude.com.